The method `client.beta.messages.stream` replaces `client.messages.stream` whenever a streamed Claude API request in the Anthropic Ruby SDK uses beta features. It accepts `betas: [...]` alongside the other arguments, and the stream it returns offers the same helpers, such as `text` and `accumulated_message`. In this example, `betas` is an array the program has already filled in.

```ruby
stream = client.beta.messages.stream(
  model: :"claude-opus-5-6",
  max_tokens: 64000,
  messages: [{ role: "user", content: "Outline a travel plan" }],
  betas: betas
)
stream.text.each { |text| print(text) }
```